Knowledge of SPL, SQL, KQL or another domain-specific language is not needed to query security data, hunt threats, build detections or investigate a particular alert when the work happens through conversation in English. Context carries over from one request to the next during the interaction. Anthropic's case study describes this capability as available to analysts using Artemis, the security platform built on Claude by the startup of that name.